Halfway through a CSS cleanup, Lucía suspects Claude is rewriting components she wanted left alone. She wants to see what it is doing right now and halt it if needed.

In a Claude Code project (Projects is in public beta on Pro, Max, Ultra, Team, and Enterprise plans), every task runs as a thread that she can open directly. She clicks the thread in the project conversation, or its row in the **Threads** tab, and it opens in the Overview pane beside the conversation. There she can read Claude's messages and see the current work, steer the task by writing in the thread's own message box, and answer any permission prompt the thread is waiting on. To interrupt, she clicks **Stop**. That button replaces the send button while the thread is working, so she finds it where she would normally send a message.